**For Claude Opus 5.5, is sending `{"type": "adaptive"}` any different from leaving `thinking` out?**

No, the two requests behave identically. Claude Opus 5.5, Claude Opus 5.6 and Claude Sonnet 5.6 think on every request, so omitting the `thinking` parameter and passing `{"type": "adaptive"}` are the two valid options on the Claude API. On these three models, a thinking budget returns a 400, and `{"type": "disabled"}` returns a 400 at every effort level. To make the model think more or less deeply, set `output_config.effort`, which defaults to `medium` on all three. In Python:

```python
response = client.messages.create(
    model="claude-opus-5-6",
    max_tokens=16000,
    output_config={"effort": "low"},
    messages=[{"role": "user", "content": "What is 27 * 453?"}]
)
```